**Q: My chart needs a trendline and `pptxgenjs` has no option for one. I assume Claude just renders the chart as a picture in that case?**

It is told not to. Anthropic's `pptx` skill in anthropics/skills instructs Claude to keep charts native, using `addChart()` for everything PowerPoint can chart. Combo charts are made by passing an array of `{type, data, options}` entries.

Trendlines and error bars are PowerPoint-native features that the library doesn't expose. For those, the skill says to compute the extra series yourself or to post-process the generated OOXML, and not to fall back to a rendered image. Images are allowed only for chart types that PowerPoint has no native form for, which the skill lists as Sankey, network and chord.